**PR Steward and the Auto-fix toggle**

PR Steward rules out Claude Code auto-fix, the feature where Claude watches a pull request and responds to CI failures and review comments. In a repository where PR Steward works on your pull requests, the **Auto-fix** toggle is unavailable. Asking for it another way doesn't get around this: a request to auto-fix a pull request that PR Steward is watching fails.